The Claude Sonnet 5.6 migration guide covers Messages API code that moves from earlier Sonnet models or from a Haiku model. It includes the new model ID, the settings that return errors, thinking changes, and a checklist for each starting model. Claude Managed Agents follows a different procedure, with its own steps for moving an agent to a new model.